Claude for Financial Advisors, an Anthropic plugin, has rules for account-only systems, meaning systems like custodians that hold accounts and their owners but no households. These rules put the decision plainly: "Which accounts make up a household is the advisor's to say." The reason given is that a joint account, a trust account or an account under a maiden name can each belong to the household with no name match. A read of the system's data cannot settle the question.